Tunnel clients on a Claude Enterprise research preview MCP tunnel lose their connection during one step of a leak response, and the engineer who runs the tunnel should expect it. The disconnection affects the clients relying on the credential being replaced. Its cause is an Owner rotating the tunnel's **Beta token**, which is how a possibly exposed Beta token is handled because it can't be revoked.